A short, correct list of the emails that a small business owner must personally deal with is the stated goal of one set of triage rules from Anthropic. To get there, the rules split incoming mail three ways, into "Needs you," "Drafted" and "Handled," and describe the whole worth of the exercise as keeping that first group brief and accurate. These rules are the triage reference of the inbox-manager skill, found in the Small Business plugin in the knowledge-work-plugins repository on GitHub.